**Lowering effort for follow-up turns can fail without thinking**

A chat app might start at `high` effort and drop to `low` for quick follow-ups. On Claude models that limit effort while thinking is off, the Claude API answers that change with a 400, and the error's leading position shows which message introduced the different level. With thinking turned off by `"disabled"` or `"between_tools"`, `output_config.effort` must stay at a single level, no higher than `high`, for the whole conversation. Varying it between turns requires adaptive thinking: omit `thinking` or send `thinking: {"type": "adaptive"}`, and don't send `"enabled"`, which these models reject.